**Q: I run ops at a company where legal tends to slow every AI project down. I heard that Anthropic's lawyers adopted Claude partly to change how the rest of the company sees them. Is that true?**

That matches what Mark Pike, Associate General Counsel at Anthropic, said in a December 2025 Anthropic article. In his words, "The goal was to turn the legal team from 'the department of no' into cross-functional thought partners." Pike also argued that the effect spreads beyond the lawyers: "When legal teams get excited about AI, we stop being the blocker for wider adoption. Other teams see what we're doing and they realize they can do it too." These are Pike's own statements about his team's aim and experience.